Linked billing carries beta status on the Claude API, where it lets customers pay for usage through their own Claude organization. Its beta header value is:

```
user-profiles-billing-2026-10-01
```

Only requests that include the `billing_policy` body field, which says who pays, need that header. The feature belongs to Claude Platform OAuth, a Beta Service made up of prerelease software. Endpoints, parameters, and behavior can change while the beta runs, and it might not be suitable for production use.